**Q: I found a file called DEBUGGING_GUIDE.md in one of Anthropic's GitHub repos. What is it, and is the project still active?**

The file is `prompts/DEBUGGING_GUIDE.md`, titled "Debugging Guide for Autonomous Development," and it is a prompt in the repository `anthropics/riv2025-long-horizon-coding-agent-demo`. The repository holds an autonomous agent system that builds full-stack applications from GitHub issues using AWS Bedrock AgentCore and the Claude Agent SDK. The guide gives that agent systematic approaches to solving problems and tells it to come back to the document when stuck.

The project is not active. It was built for the AWS re:Invent 2025 demo and is now archived and unmaintained. The code is provided as-is for reference, with no further updates, bug fixes or security patches, and issues and pull requests will not be reviewed.